In "Retrying a refused request on another model," an Anthropic example for Claude Platform, the second model does more than receive a single retried request. The example has the application detect a refusal (a request that the first model declined) and send the request to a second model, and then it keeps the conversation on that second model. Under this pattern, the turns that follow the retry go to the model that took over.